Two complaints land on the developer of an open-source-license explainer that uses Claude through the Claude API. One reviewer says summaries drop points, and another says they drift from the terms the lawyers use. The team has expert-written reference summaries but only a single "match" number.

The complaints call for different metrics, both comparing generated text with references:

- **ROUGE** measures the overlap between the generated summary and an expert-created reference summary. It focuses primarily on recall and is useful for evaluating content coverage, which addresses the dropped points.
- **BLEU** was originally developed for machine translation and can be adapted for summarization. It measures the precision of n-gram matches (runs of consecutive words). A higher score indicates phrases and terminology similar to the reference, which addresses the drifting vocabulary.

Reporting both in the prompt's empirical evaluation lets the developer follow each complaint separately.